**Where a finished Message Batch keeps its output**

*My Claude batch has ended, great! But where do I actually pick up the answers? A coworker says she grabs hers from the Console, and I was planning to pull the whole file into memory.*

The Message Batches API offers the results for download at the `results_url` property of the Message Batch. The Claude Console is a second route, available if your organization's permissions allow it.

Reconsider loading everything in one go, though. Batch results can be large, so stream them back instead of downloading them all at once. In the Python SDK, iterating over `results` does the streaming:

```python
client = anthropic.Anthropic()

for result in client.messages.batches.results("msgbatch_01HkcTjaV5uDC8jWR4ZsDV8d"):
    print(result.custom_id, result.result.type)
```